Picture a `session.status_idled` delivery that never reaches your handler while a Claude Managed Agents (beta) session waits for approval. A monitor built only on webhooks would not notice. The remedy is a recurring job that lists sessions and inspects those that are idle. Sessions with async tools need a wider sweep, because a call can be waiting on your answer even though the status is `running`.